Farah wrote instructions for filing expenses through her Claude plugin's connector and labeled them "Steps for the expense workflow." When users mention a receipt, Claude doesn't pick the instructions up.

The label is what to fix. Claude decides when to load a skill from its `description` line, which should describe situations a user would be in, not summarize the file. A skill that uses a bundled connector lives at a path like `skills/file-expense/SKILL.md`, with the folder name matching `name`, and its steps name the connector's tools:

```markdown
---
name: file-expense
description: File an expense report. Use when the user mentions a receipt, reimbursement, or expense, or asks to submit spending for approval.
---

To file an expense:

1. Read the amount, date, merchant, and currency from the receipt.
2. Call the expenses connector's `create_report` tool with those fields.
3. Reply with the report number and its approval status.
```